Tool selection and sampling both have fewer options in Claude API requests that set a fixed thinking budget. For tools, `auto` and `none` are the two usable `tool_choice` values. For sampling, limits apply to `top_k`, `top_p`, and `temperature` for as long as thinking is on. The feature that brings these constraints is extended thinking, which is deprecated.